A design studio keeps all of its staff accounts with Google. Marisol, its only administrator, wants the designers to use those accounts when Claude Desktop connects to the studio's LLM gateway, and she is about to create a Google client of the **Desktop app** type for the job.

She should stop there. Google Workspace must not be used as the identity provider for Claude Desktop gateway single sign-on, the setup in which the app signs each user in through an OpenID Connect provider and sends a per-user token to the gateway. Google's token endpoint requires a client secret even for a **Desktop app** client, and Claude Desktop doesn't send a client secret in this sign-in.

The route that does let Marisol's designers sign in with Google is a gateway that runs its own sign-in, such as a Claude apps gateway.